**Q: What does Claude's theory-of-change diagram look like? Can I tell at a glance which steps are shaky?**

In Claude Academy's youth mentoring example you can, because the arrows are color-coded. Amber marks links that rest on assumption more than data, and a legend distinguishes weak assumption from stronger evidence. The connected boxes in that diagram are program inputs, consistent meetings, trusting relationship, engagement and belief, navigating obstacles, future orientation, on-track behavior, and graduation. A note invites you to click any arrow to see its underlying assumption. The diagram also offers follow-up buttons that ask what would break a link and what should be measured. Treat the colors as Claude's reading of the program and check them against what you know.